Amazon Bedrock, Google Cloud Vertex AI, Microsoft Foundry and Claude Platform on AWS each call for an availability check before code depends on a Claude feature. The check applies to Claude Platform on AWS as well, even though Anthropic operates it with same-day parity. When the feature turns out to be unsupported on the target platform, two routes remain: call the first-party Claude API for that work, or solve the problem with a different approach.